**Code inside our Claude Managed Agents sandbox calls the Claude API. It worked for weeks, and now some calls are rejected, though not in every sandbox. What happened?**

Check whether those are cloud sandboxes with `limited` network access. On December 15, 2026, the Claude API started rejecting more calls from Managed Agents cloud sandboxes with that setting. One example is a call made with another organization's API key or token. The errors reach sandboxes in stages, which can explain why some of yours fail while others still succeed. A sandbox that works today may not have received the change yet. Anthropic's guide "Claude API restrictions in limited sandboxes" lists the affected calls and explains how to move them.